**Remote Control and cloud environments in Claude Code**

Remote Control is a Claude Code feature that connects the web and mobile interfaces to a session on the user's own machine. That session works with the machine's network and files. It does not run in a cloud environment, the configuration that Claude Code cloud sessions use for network access, environment variables, network secrets, and setup scripts.